**Market research and market write-up compared in initiating-coverage**

Market size and growth appear twice in Task 1 (Company Research) of the initiating-coverage skill, which belongs to the equity-research plugin in Anthropic's financial-services repository. They are first research items in Step 5 (Industry Analysis), and they return as written content in Step 7 (Synthesis and Writing).

**Size.** In Step 5, Claude is told to establish the total addressable market (TAM), the serviceable addressable market (SAM), the serviceable obtainable market (SOM) and the current penetration rate. In Step 7, the Market Opportunity section, targeted at 500-700 words, covers TAM sizing along with its methodology, the company's serviceable market, its market share opportunity and its penetration strategy. The research step asks for a penetration rate, and the written section asks for a penetration strategy.

**Growth.** Step 5 calls for two rates, the historical market growth rate and the projected rate for the next 3-5 years. It also asks which key trends are speeding growth up or slowing it down, and which technology changes are affecting the industry. In Step 7, market growth projections are part of Market Opportunity. The separate Industry Overview section, at 800-1,200 words, reports historical and projected growth rates as well as key trends and drivers.

**Evidence.** The document closes with a Data Sources section, where every source used is listed with dates and URLs and grouped by source type.